A stakeholder for a library's book-recommendation bot wants to read each prompt edit right on the results page. The developer has only the basic report, and his first idea is to overwrite it with a fancier hand-made file.

The `/claude-api hillclimb` workflow handles this differently. Whatever the generated report lacks is built as an extra page beside `report.html` in the flow directory, `.claude/hillclimb/<flow>/`, and never in place of it. With the lite builder, `build-report-lite.mjs`, such a request might be a chart, the diff shown on the page, or a dashboard.

He leaves `report.html` as the builder writes it and adds a second page for the diffs, following the part headed "Pages beyond `report.html`" in the claude-api skill's `shared/evals/report/SCHEMA.md`. Extra pages are made when someone asks for them and are not offered unprompted.